**Reference card: where each auth library keeps its ES256 setting for Sign in with Claude**

ID tokens issued by Sign in with Claude (beta) are signed by Anthropic so that an app can check that they are real. Of the two available algorithms, ES256 and RS256, an app gets ES256 unless it has been switched to RS256 in the Claude Console. A library or service that expects RS256 but is able to verify ES256 should therefore be pointed at ES256. The location of that setting depends on the product.

- **`openid-client` v5:** in the client's metadata, set `id_token_signed_response_alg` to `ES256`.
- **NextAuth.js v4:** the key and value are the same, `id_token_signed_response_alg` set to `ES256`, and they go in the provider's `client` option.
- **Spring Security (OAuth 2.0 login):** configure a resolver that returns ES256 as the expected algorithm. Spring's Advanced Configuration page at https://docs.spring.io/spring-security/reference/servlet/oauth2/login/advanced.html covers it.
- **WorkOS:** open the OIDC connection's **Advanced settings** and set the WorkOS **ID token signing algorithm** to ES256.
- **Anything else:** look for the algorithm setting in that library's or service's own docs.

**When none of these entries applies**

Reconfiguring the library is the first of three approaches for an algorithm mismatch or a missing library, and the rule is to use the first one that fits. If the library or service cannot verify ES256, the second approach applies: switch the app to RS256 in the Claude Console. If no library selects the signing key for you, the third applies: verify the signature yourself.